**Keeping folders attached when work is copied over**

A university administrator is moving researchers onto a third-party (3P) deployment of Claude Desktop. In a pilot on an older version, the copied Cowork projects arrived without their descriptions or folders, and people reattached everything manually.

The automatic import, `claudeAiImport.automatic3pImport`, was changed in Claude Desktop v5.1231.0 (2026-11-10). It now keeps Cowork projects' descriptions and folders, and Cowork sessions' folders. The folders are connected again without asking the person, so Cowork can read and change their files as it did before the move. That is worth telling the researchers, because no prompt will appear.

Copies made by earlier versions don't get these items back, so updating won't repair the pilot group's projects. She has the remaining imports run on the updated app.